**Troubleshooting: production agents changed behavior with no application deploy**

*Symptom.* Agents that use a custom Agent Skill through the Claude API start acting differently, although nobody changed the application code. An Agent Skill is a directory of instructions (`SKILL.md`) and bundled files that is uploaded with the Skills API.

*Likely cause.* The production requests leave out `version` for the Skill. Without that field, a request uses whichever version is latest. Skills API distribution is scoped to the workspace, so an uploaded Skill is available to every workspace member, and a new version from anyone in that workspace changes what unpinned production agents run immediately. Note that sharing works differently on Claude Models on Google Cloud (Anthropic managed).

*How to confirm.* Check whether the requests set `version`. Then compare the latest uploaded version with the deployed version listed in your internal Skill registry. That registry should also name the owner, who can explain the upload, and give the date and results of the last evaluation. Its other fields are the Skill's purpose and its dependencies, meaning required MCP servers, packages, or external services.

*Fix.* Pin production to the last known-good version. This relies on having retained the previous version as a fallback, which is the standard rollback plan: when a new version fails evaluations in production, go back at once.

*Prevention.* Set a specific `version` on every production Skill. Reserve the latest version for development and testing, where picking up new changes is the point, since those environments validate a change before it is promoted.